A yoga instructor who suggests breathing apps to her students asks whether one of them will soon add spoken guidance or movement, and who is doing the work on it. For Respiro, the iOS stress management app created by Kostiantyn Vlasenko, Anthropic's profile of May 1, 2026 described what was then in progress.

At that date Vlasenko was building voice-guided practices and motion exercises into the app's next release. He worked from a roadmap that Claude helped him write. He still held his regular job as a project manager at Mythical Games, and he was logging seven or eight hours of coding sessions after finishing his workday. "I would say that Claude Code is my new addiction," he said. The instructor should treat these features as planned for the next release as of that profile.